`strict: true` enables strict tool use, and `output_config.format` requests JSON outputs. Both are parts of structured outputs, which Claude Fable 5.2 and Claude Mythos 5.2 don't offer in an organization with customer-managed encryption keys (CMEK). The same limit applied to Claude Fable 5.1. In such an organization, remove either setting from requests to these models, and let the application's own code check that the output is valid.